**The Market Researcher Plugin**

Market Researcher is a plugin listed in the Claude marketplace on claude.com. Its input is a sector or a theme. From that starting point it produces four things: an industry overview, a competitive landscape, peer comps and an ideas shortlist. "Comps" is short for comparables, meaning the companies that are set beside one another for comparison, and "peer comps" are those comparisons drawn across a peer set.

The plugin includes six components:

1. competitive-analysis
2. comps-analysis
3. idea-generation
4. pptx-author
5. sector-overview
6. market-researcher

The last of these shares its name with the plugin, so the two are easy to confuse. Market Researcher, with capitals and a space, is the whole marketplace listing. The hyphenated, lowercase market-researcher is one of the six components inside it.

According to the listing, the market-researcher component produces sector or thematic market research. Its output has four parts that line up with the plugin's own summary: an industry overview, a competitive landscape, a trading-comps spread of the peer set, and a thematic ideas shortlist. The component's description adds detail to two of those parts, since it calls the peer comps a trading-comps spread and calls the ideas shortlist thematic. It also states how the work is delivered: the four parts are packaged as a research note.